A computer that goes to sleep during a request can break Claude Code's connection, and Claude Code retries at the same points where it would retry an ordinary dropped connection. When the retry label gets as far as stating the cause, it reads `Connection lost while your computer was asleep`. Should the turn end after Claude finished thinking and before any text or tool call began, Claude Code reports `Your computer went to sleep before a response was produced`.